An engineer at a property listings company writes a dispatcher that launches a container for everything that comes off the job queue, assuming each item is an agent conversation to serve.

That assumption needs a check. The company uses Claude Managed Agents in a self-hosted environment, where the work poller yields work items claimed from Anthropic's queue. An orchestrator that dispatches containers itself must skip any item where `work.data.type != "session"`. In the Python SDK:

```python
async for work in client.beta.environments.work.poller(
    environment_id=environment_id,
    environment_key=environment_key,
    auto_stop=False,
):
    if work.data.type != "session":
        continue
    ...  # start a container for session work.data.id
```

The filter is needed only in code that starts containers. The SDK worker method `handle_item`, which services one already-claimed item, performs the check automatically. A loop that hands each item directly to `handle_item()` can therefore leave out the condition.